**Decision guide: when and where a resource can be attached to a Claude Managed Agents session**

Sessions in Claude Managed Agents (beta) can have resources attached. Three types matter here: `file`, `github_repository` and `memory_store`. Two questions decide what is allowed.

**Does the session already exist?** If so, the tool is AddResource, `POST /v1/sessions/{session_id}/resources`. It attaches a `file` or a `github_repository`. In Python and TypeScript the call is `client.beta.sessions.resources.add`; the method is named `add`, not `create`. A `memory_store` cannot go through this endpoint. Memory stores attach only while the session is being created, so the decision to use one comes before `POST /v1/sessions`.

**Is the environment self-hosted?** An environment with `type: "self_hosted"` narrows the choice to one type. Its sessions take `memory_store` resources, at creation, and nothing else. Both `file` and `github_repository` are rejected.

| Need | Environment that is not self-hosted | Self-hosted environment |
| --- | --- | --- |
| Add a `file` to an existing session | AddResource | Rejected |
| Add a `github_repository` to an existing session | AddResource | Rejected |
| Use a `memory_store` | At session creation only | At session creation only |

Taken together, the rules leave AddResource with nothing to attach in a self-hosted environment: the two types it handles are refused there, and the one permitted type is limited to creation time.

To see what a session ended up with, call ListResources, `GET /v1/sessions/{session_id}/resources`. An individual resource lives at `/v1/sessions/{session_id}/resources/{resource_id}`, where `GET` reads it (GetResource), `POST` changes it (UpdateResource) and `DELETE` takes it off the session (DeleteResource).